**Q&A: The complete breakout room workflow in the Zoom plugin's Windows Meeting SDK guide**

*I found a breakout rooms example in Anthropic's knowledge-work-plugins repo. Which SDK version was it written against, and does it tie the pieces together anywhere?*

The breakout rooms guide for the Zoom Windows Meeting SDK states that it is based on Zoom Windows Meeting SDK v6.7.2.26830. The guide belongs to the meeting-sdk skill of the partner-built Zoom plugin in the GitHub repository anthropics/knowledge-work-plugins. It closes with a complete workflow example in C++, which strings the earlier role-by-role snippets into four handlers: `OnInMeeting`, `OnCreatorRoleReceived`, `OnRoomsCreated` and `OnAttendeeRoleReceived`. A short list of related documentation and the version note follow the code.

---

*First thing to do once my app is in the meeting?*

Set up the listener. In the Zoom plugin's complete breakout room workflow for the Zoom Windows Meeting SDK, the `OnInMeeting()` handler calls `SetupBreakoutRoomListener()` before anything else and then waits for the role callbacks to arrive:

```cpp
void OnInMeeting() {
    // Set up listener first
    SetupBreakoutRoomListener();
    
    // Wait for role callbacks...
}
```

The role callbacks are notifications such as `onHasCreatorRightsNotification` and `onHasAttendeeRightsNotification`. Each one hands the app the interface pointer for a role, for instance `IBOCreator*` or `IBOAttendee*`. The handler makes no room-related calls of its own.

---

*I'm new to the Zoom Windows Meeting SDK and keep getting lost in all the interfaces. If I'm the host, what's the overall order for getting breakout rooms going?*

The Zoom plugin's workflow example for the Zoom Windows Meeting SDK numbers five steps on the host side:

1. Configure options.
2. Create rooms.
3. Wait for the `onCreateBOResponse` callback.
4. Assign users.
5. Start the rooms.

Steps 1 through 3 sit in the handler `OnCreatorRoleReceived`, and steps 4 and 5 sit in `OnRoomsCreated`. A host typically holds the Creator, Admin and Data roles together, and those are the three interfaces (`IBOCreator`, `IBOAdmin`, `IBOData`) that the two handlers receive.

---

*My understanding is that once the Creator role arrives, the sample sets the options before it makes any rooms, and each room is one call with a name. Correct?*

Yes. In the Zoom plugin's Windows Meeting SDK workflow example, `OnCreatorRoleReceived` runs `ConfigureBreakoutRooms(creator)` first. After that, each room is created by a call to `creator->CreateBO()` with a wide-string name:

```cpp
void OnCreatorRoleReceived(IBOCreator* creator, IBOData* data) {
    // Step 1: Configure options
    ConfigureBreakoutRooms(creator);
    
    // Step 2: Create rooms
    creator->CreateBO(L"Team Alpha");
    creator->CreateBO(L"Team Beta");
    
    // Step 3: Wait for onCreateBOResponse callback...
}
```

`IBOCreator` is the interface of the Creator role, which can create and modify breakout rooms, configure settings and preassign users. "Team Alpha" and "Team Beta" are sample names.

---

*I figured I'd call CreateBO and assign people on the very next line. That's how the example does it, right?*

No. The breakout room workflow in the Zoom plugin's Windows Meeting SDK guide stops after its calls to `IBOCreator::CreateBO` and waits for the `onCreateBOResponse` callback. The function that creates the rooms, `OnCreatorRoleReceived`, ends with the comment `// Step 3: Wait for onCreateBOResponse callback...` and contains no assignment code. Assigning users and starting the rooms both come afterwards, in a separate handler named `OnRoomsCreated`. To match the example, move your assignment calls out of the creation function and run them once that callback has arrived.

---

*After the rooms exist, which interfaces do I need for placing people and kicking things off? I've shipped SDK integrations before, so just the signatures.*

You need three: Creator, Data and Admin. The Zoom plugin's Windows Meeting SDK workflow example passes all of them to `OnRoomsCreated`:

```cpp
void OnRoomsCreated(IBOCreator* creator, IBOData* data, IBOAdmin* admin) {
    // Step 4: Assign users
    PreassignUser(creator, data, L"John", L"Team Alpha");
    PreassignUser(creator, data, L"Jane", L"Team Beta");
    
    // Step 5: Start rooms
    StartBreakoutRooms(admin);
}
```

The helper `PreassignUser` takes the Creator interface (`IBOCreator*`) and the Data interface (`IBOData*`), followed by a user name and a room name. Starting the rooms is handled by `StartBreakoutRooms(admin)`, which takes only the Admin interface (`IBOAdmin*`). Preassignment runs first and the start call comes last.

---

*For an ordinary participant, I assume the app just joins whatever room they were given as soon as it learns they're an attendee. Am I missing a step?*

That matches the example. On the participant side of the Zoom plugin's breakout room workflow for the Zoom Windows Meeting SDK, the handler for receiving the Attendee role makes one call:

```cpp
void OnAttendeeRoleReceived(IBOAttendee* attendee) {
    // As a participant, join your assigned room
    JoinMyBreakoutRoom(attendee);
}
```

`IBOAttendee` is the Attendee role's interface, which lets a user join an assigned room and request help from an admin. The guide's `JoinMyBreakoutRoom` helper checks that the pointer is not null, reads the assigned room's name with `GetBoName()`, and joins with `JoinBo()`. No room name or ID is passed in.